**`inferenceIdpOidc` in Claude Code managed settings**

`inferenceIdpOidc` is one of two values that set up company sign-in through device management, a feature added in Claude Code 2.1.347. The other is `ANTHROPIC_BASE_URL`. With both set in managed settings, people sign in to Claude Code through the company's identity provider, and no `apiKeyHelper` script is needed.